`client.beta()` is the namespace in the Anthropic Java SDK that holds the Claude Managed Agents resources. Three accessors hang off it. `client.beta().agents()` handles agents, the persistent objects that carry model, system prompt and tools. `client.beta().environments()` handles environments, such as a cloud environment with a networking configuration. `client.beta().sessions()` handles sessions, each of which references an existing agent. All three offer a `create` method.